`repo:your-org/*` is too broad to stand alone as the `subject_prefix` of a GitHub Actions federation rule for the Claude API. It accepts every repository in the organization. With no `ref` constraint, it also accepts `pull_request` runs triggered from forks, which means anyone able to open a pull request against a matching repository could obtain a federated Anthropic token. In Workload Identity Federation, lock the rule's `match` block to the narrowest scope that fits the use case.

```json
"match": { "subject_prefix": "repo:your-org/*" }
```

The snippet shows the risky pattern to avoid.